Before adding any tool to his team's setup, Marcus, an engineering lead, writes down which outside address it talks to. A developer on his team has asked for a Claude plugin that searches ThoughtSpot's developer documentation, and Marcus needs that one line filled in.

The plugin is ThoughtSpot Spottercode, listed in the Claude marketplace. Under "What's included," its listing names a connector called Spottercode, a component that links the plugin to an outside address, and states that it connects to spottercode.thoughtspot.app. That hostname is what goes in Marcus's notes.

The connector is one of four items in the plugin. The other three are get-developer-docs-reference, get-rest-api-reference and get-visual-embed-sdk-reference, each described as guidance on one area of ThoughtSpot development.